`x-amz-security-token` and `anthropic-workspace-id` are two extra headers in the Claude Platform on AWS example for Retrieve a Vault, the beta endpoint that fetches a Claude Managed Agents credential vault. The first carries the AWS session token and the second carries the workspace ID. They are sent together with the version and beta headers:

```bash
-H 'anthropic-version: 2026-10-21' \
-H 'anthropic-beta: managed-agents-2026-04-01' \
-H "x-amz-security-token: $AWS_SESSION_TOKEN" \
-H "anthropic-workspace-id: $ANTHROPIC_AWS_WORKSPACE_ID"
```